A solar-installation proposal generator has outgrown the workspace where its installers' requests run. The installers pay through Linked billing (beta, Claude API), which charges their own Claude organizations, and requests using their access tokens run in the app's default workspace. Changing it takes six steps, in order:

1. Make the operator service account, the back end's billing identity, a member of the new workspace.
2. On the app's **Client authentication** tab in the Claude Console, click **Change workspace**, select the workspace, and click **Save**.
3. Wait a few minutes.
4. Refresh the OAuth tokens of every customer holding a refresh token.
5. Have customers without one approve again with the same scope.
6. Archive the earlier workspace if it isn't needed, and no sooner, because archiving revokes tokens.

Skipping step 3 is risky: until the change reaches `auth.claude.com`, a refresh can return tokens that still run in the earlier workspace.